"What schema do I write for an internet lookup?" wonders the developer of a window-cleaning scheduler. She has defined her own functions for Claude before, each with a description and a list of inputs, and is drafting the same for rain checks.

She can skip that draft. In Anthropic's Python streaming example for the Claude Messages API, run on `claude-opus-5-6`, the web search tool is declared with three keys: a type, a name and `max_uses`.

```python
tools=[{"type": "web_search_20250305", "name": "web_search", "max_uses": 5}]
```

The type is `web_search_20250305`, the name is `web_search`, and `max_uses` is 5. Neither `description` nor `input_schema` appears. A custom tool looks different: the `get_weather` tool in Anthropic's streaming tool use example has a `name`, a `description`, and an `input_schema` with a required `location` string. The scheduler can pass the three-key entry to `client.messages.stream` as it stands.